Devon evaluates software for a small marketing agency. His manager asks how much link-shortening work an AI assistant can take on and wants a number along with the areas covered, with any boast clearly attributed.

The Claude marketplace listing for the Bitly plugin supplies both. It says the plugin gives access to 27 tools spanning link creation, analytics, organizational management and more. The same listing goes on to say this makes it "the most complete link management solution available in any AI assistant."

Devon should report the two statements as what the listing says. The count of 27 and the named areas describe scope. The superlative is the listing's own claim about the Bitly plugin compared with other AI assistants, so his memo quotes it and credits it to the Bitly listing at claude.com/marketplace/plugins/bitly.